Repository skill discovery in Claude Managed Agents, the scan of a mounted GitHub repository's root `.claude/skills/` directory, runs once. It happens at session start, and the result is persisted for that session. Pushing a new skill to the repository mid-session does nothing for the running session. The next session created against that repository sees the skill. The feature is part of the beta and applies to `anthropic_cloud` environments only.